Lena's repository lists a remote simulation server in `.mcp.json`. Its long-running tool works from her terminal, but in a Claude Code cloud session it returns an error from the server.

The tool works only as an MCP task, meaning a long job that the Model Context Protocol (MCP) server runs itself. In cloud sessions, servers that come from `.mcp.json` or from a plugin get no tasks, so a task-only tool returns the server's error.

In the cloud, MCP tasks work with claude.ai connectors that support them on protocol revision 2026-07-28. Lena's fix is to add the remote server as a connector instead. Calls can then become tasks in cloud sessions that she starts herself in Anthropic-hosted environments, provided the connector supports tasks on that revision.